**Reaching Google managed Claude models from PHP**

Claude Models on Google Cloud comes in two forms, Google managed and Anthropic managed, and the Anthropic PHP SDK treats them separately. When an application targets the Google managed form, the class it needs lives in the `Vertex` namespace, and the way to build it is a static call:

```php
use Anthropic\Vertex\Client;

$client = Client::fromEnvironment();
```

In full, the class is `Anthropic\Vertex\Client` and the creation method is `::fromEnvironment()`.